`switch_tab` and `close_tab`, members of the Claude API's browser use tool (`browser_toolset_20260801`), take a `tab_id` from Claude that the API renders into the result text. For that reason the input falls under the same limits as a `tab_id` in a `browser_state` block, the tab report your application returns: non-empty, at most 4,096 characters, and free of control characters (including newlines) and Unicode line or paragraph separators. If the `tab_id` in a call violates these limits, answer with an error result and no `browser_state` block.